Nadia asked Claude Code to tidy a payments module in a cloud session and has been scrolling through the chat trying to work out how much code it touched.

Once Claude has pushed its changes to a branch, the **Changes** card in the panel beside the chat gives her the count of lines added and removed, for example `+42 -18`. Clicking those line counts opens the diff view, where she can read the edits.

Her panel happens to be hidden. To bring it back, she clicks **Activity panel** or **Show session rail** in the session's title bar. If neither button is there, she opens the title bar's **⋯** menu, selects **View options** or **More > View options**, and then selects **Show session rail**.